**Steward cannot start on pull requests** is a message on the **Claude Ship** page in a Claude organization's settings. It appears when there are no usage credits left to spend. Usage credits pay for the work of Claude Code's PR Steward, the feature that pushes fixes to GitHub pull requests, so without them PR Steward doesn't start. To clear the problem, add usage credits or raise the limit on the **Usage** page.